`authorization_servers` is a list in a remote MCP server's OAuth discovery metadata, and Claude's OAuth client reads only its first entry. Any entries after the first go unused. This behavior is one of the points where Claude is stricter or more specific than the MCP authorization specification, and it applies to connectors in claude.ai, Claude Desktop, Claude mobile, Claude Code, and Cowork alike, since they share one authentication infrastructure.